**Does each EFS end customer get their own bucket and key in my Google Cloud project?**

*They each have a user profile, so I figured storage was per customer too, and that disabling a key would affect only one of them.*

Profiles are per customer, but storage is shared. With Enterprise Frontier Safeguards (EFS, beta) on Claude Models on Google Cloud (Google managed), all end customers in your project share its bucket and encryption key for each region.

An unavailable bucket or key therefore affects every end customer who uses it, and no one else. If several end customers send requests through your project in the `us` region and that region's bucket goes down, all of them are affected. One key can serve several regions, so disabling it reaches end customers in each of those.